Priya manages clinical affairs at a small company developing a wearable medical device. The next step is a study, and she needs a written plan for it that follows FDA and NIH expectations.

The Clinical Trial Protocol skill fits this job. It belongs to the Life Sciences Marketplace for Claude Code (GitHub repository anthropics/life-sciences), where skills are domain-specific workflows that extend Claude's expertise. The marketplace's README describes its purpose as generating "FDA/NIH-compliant clinical trial protocols for medical devices or drugs." Because devices are covered as well as drugs, Priya's product is within its stated scope.

Its plugin ID is `clinical-trial-protocol@life-sciences`. She adds the marketplace in Claude Code and then installs the skill:

```bash
/plugin marketplace add anthropics/life-sciences
/plugin install clinical-trial-protocol@life-sciences
```